If a member who shared a connector (MCP server) on a Claude artifact keeps view access but loses edit access, the Compliance API logs `sharer_lost_edit_access` when the artifact is next opened, which may lag the actual change. Removal by the sharer or by someone who can edit gives `withdrawn`. A newer share of a connector with the same name, whether another member's or the same member's after reconnecting, gives `replaced`. These values belong to the `reason` field of `claude_artifact_connector_share_revoked`. The list may grow, unknown values count as `withdrawn`, and `unspecified` never appears.